**Determining the outcome of an organization directory resync**

An organization directory resync starts asynchronously, and Anthropic's Compliance API reports its start, success and failure under separate activity types. The launch shows up as `org_directory_resync_started`, a successful finish as `org_directory_resync_completed`, and a failure as `org_directory_resync_failed`. To tell which run an activity refers to, read the UUID that identifies the run, which all three types returned by `GET /v1/compliance/activities` supply as a string in `resync_uuid`.